**Which Claude marketplace connector covers projects, sprints, work items and users?**

Projects, sprints, work items, users and related project data make up the scope that one Claude marketplace listing gives for its connector. Users are on that list alongside the agile planning objects, so the stated scope is not limited to sprints and work items. The connector described this way is the Zoho Sprints MCP connector, listed on claude.com as Zoho Sprints and intended for AI assistants that manage agile projects using natural language.